**Q: Checking my understanding before a design review: Zoom webhooks get set up once when the app is created, and I don't register a new one each time a meeting starts. Correct?**

Correct. The "Retrieve Meeting Details and Subscribe to Events" guide in the partner-built Zoom plugin for Claude says webhooks, Zoom's HTTP event deliveries to your server, are configured at app creation time in the Marketplace portal. It lists "Dynamically enable webhooks when meeting starts" as a mistaken expectation. It says the same of "Create a webhook subscription per meeting", because one subscription receives events for all meetings. To act on a particular meeting, the guide advises filtering events by meeting ID in your handler code.